Anthropic's xlsx skill, in the anthropics/skills repository, has a rule for cases where Claude edits a sheet's XML directly: delete the `<v>` element, which holds the value, from each changed formula. The reason concerns the skill's recalculation script, `recalc.py`. If a mistaken formula keeps its value, the script lists it and does not report it as an error.